An assistant general counsel must write up a short telephone meeting of the audit committee. Nothing was circulated beforehand, so she has no slides and no written agenda to hand over.

Drafting can still go ahead under the board-minutes skill in the corporate-legal plugin of Anthropic's claude-for-legal repository. When there are no materials, the skill tells Claude to ask for the agenda items verbally and to proceed with placeholders for the discussion content. Each gap gets this marker, and Claude is to flag it clearly:

```
[PLACEHOLDER — summarize discussion here]
```

The skill's rule on the gaps is direct: "Do not fabricate discussion content." Board minutes are a legal record that needs to be accurate. The counsel tells Claude which items the committee took up, receives a structured draft with visible placeholders, and supplies what was discussed herself.